# Decision guide: is it time to move a Claude API agent to a cheaper model?

Three questions, drawn from the Claude Cookbook guide "Cost Optimization on the Claude API" (August 9, 2026), help decide whether a model change is the right move.

**Does the agent solve the problem today?**
If it does not, set cost aside for now. Get it working first, even when the unit economics do not yet scale, since an agent that fails at the task cannot be made cost-optimal. Model selection also sits near the bottom of the guide's checklist, because it directly constrains the intelligence of the product.

**Which number are you comparing?**
A per-token price list can point the wrong way. A model with a higher sticker price may turn out cheaper if it finishes the job in fewer turns. Compare cost per task, meaning everything spent across all of the turns needed to complete one task, and not cost per token.

**Does your request code fit every candidate model?**
In the Anthropic Python SDK, adaptive thinking and an effort level are set on a Messages request with `thinking` and `output_config`. The guide's code leaves both out for Haiku, noting that Haiku takes neither thinking nor effort. A trial on Haiku therefore needs a branch like this one, where `HAIKU` is your constant for the Haiku model ID:

```python
extra = {}
if model != HAIKU:
    extra |= {"thinking": {"type": "adaptive"},
              "output_config": {"effort": "high"}}

r = client.messages.create(model=model, max_tokens=4096, system=system,
                           tools=tools, messages=messages, **extra)
```

Once the agent works, the comparison is per task and the request suits each model, run the candidates through the same eval and check which ones still clear the quality bar.